Recording and management controls are examples of host-only features in a Zoom meeting app, and an Android app built on the Meeting SDK applies such features conditionally. The wording is "App applies host-only features conditionally (recording, management controls)," and it is step three of the start (host) pattern in the partner-built Zoom plugin for Claude, published in the GitHub repository anthropics/knowledge-work-plugins.